A freelance developer maintains back-office scripts for three clients: a bakery chain, a law firm and a bike courier service. Each client has its own Anthropic organization, and she once ran a cleanup script against the wrong one. She wants every script to begin by printing information about the organization that its credential belongs to.

The Admin API on Claude Platform, which manages an organization itself rather than sending messages, returns organization info at `GET /v1/organizations/me`. In the Python SDK (releases from August 26, 2026 on), the call sits directly on the organization accessor:

```python
print(client.beta.organization.retrieve())
```

The default client reads an Admin API key (`sk-ant-admin...`) from the `ANTHROPIC_API_KEY` environment variable automatically. For a quick check in a terminal, the `ant` CLI offers the same lookup:

```bash
ant beta:organization retrieve
```